# Decision guide: which credential type for a Claude Tag bundle?

A credential in a Claude Tag bundle lets Claude call a service without seeing the secret. The Claude Tag API (beta, Claude Enterprise plans) can create four types. You name one in `auth.type` and place its fields next to `type` inside the same `auth` object. Choose by what the service gives you.

**Does the service expect an API key or token in an HTTP header?** Pick `bearer`. Its one field, `headers`, is a list of objects that each have a `name` and a `value`:

```json
"auth": {
  "type": "bearer",
  "headers": [
    {"name": "Authorization", "value": "Bearer $BILLING_API_KEY"}
  ]
}
```

In this fragment, `$BILLING_API_KEY` is an environment variable that the shell fills in when the body is a heredoc.

**Do you have a username and a password?** Pick `basic`, and send `username` and `password`.

**Is it a Google Cloud service account?** Pick `gcp_service_account_key`. Send the text of the JSON key file as `key`, along with `scope`. A `subject` is optional.

**Did you get a private key for the OAuth 2.0 JWT bearer flow?** Pick `oauth2_jwt_bearer`. Four fields are required: `private_key`, `token_endpoint`, `issuer` and `audience`. Three more are optional: `subject`, `scope` and `jwt_lifetime_seconds`.

**Is it some other type, such as an OAuth sign-in?** The API can't create it. Those types are read-only there: your system can list them, but adding, changing and deleting them happens in claude.ai.

Note that `scope` is required for the Google Cloud type and optional for the JWT bearer type. Whichever you choose, anyone who can work with Claude where the bundle applies can have Claude use the credential.